**Glossary of Claude Platform organization management terms**

**Admin API.** The Claude Platform API for running an organization. Among its jobs are managing members, invites and keys. You can call it from the SDKs or from the CLI. Its guide, which includes how to authenticate, is `https://platform.claude.com/docs/en/manage-claude/admin-api.md`.

**`cost_report`.** One of the two legacy Usage & Cost Reports endpoints. It is called with curl only, since the SDKs have no support for it.

**Federation issuer, federation rule.** Two kinds of object managed through the WIF Admin API. See *WIF Admin API*.

**Service account.** The third kind of object that the WIF Admin API manages.

**`usage_report`.** The other legacy Usage & Cost Reports endpoint, with the same restriction as `cost_report`: curl-only and absent from the SDKs. For either endpoint, check which platforms offer it at `https://platform.claude.com/docs/en/manage-claude/usage-cost-api.md`.

**WIF Admin API.** The administrative interface for service accounts, federation issuers and federation rules on Claude Platform. Its documentation is at `https://platform.claude.com/docs/en/manage-claude/wif-admin-api.md`.

**Workspace.** A unit within an organization that has its own members. The API can create a workspace, list workspaces and archive one.

**Workspace member management.** Handling the membership of a single workspace, which is also possible by API. It is documented with the other workspace operations at `https://platform.claude.com/docs/en/manage-claude/workspaces.md`.